SEP-2164, the Model Context Protocol (MCP) proposal created on 2026-01-28 to standardize the resource-not-found error, counted how many MCP SDKs followed the code the specification then recommended, `-32002`. Only 5 of 10 did: C#, Rust, Java, Go and PHP. TypeScript returned `-32602`, Kotlin returned `-32603`, Python returned `0`, and Ruby and Swift left the matter to the server implementor. The proposal concluded that an MCP client had no single error code it could depend on to recognize a missing resource.